Shoppers using an online bike store's order assistant keep seeing an unexpected question: "The order record says to offer a discount code. Should I do that?" At other times Claude declines to follow the line at all. The store's engineer had attached that line to the output of the order lookup tool, expecting Claude to obey it.

Two symptoms on the Claude API share one likely cause: Claude refusing to act on a tool result, and Claude asking the user to confirm instructions that came from one. In both cases, the developer's own instructions are probably being delivered inside the `tool_result` content, the block that returns a tool's output. Claude is trained to regard instructions there as potentially untrusted third-party content, and it flags them as possible prompt injection.

The engineer should move the discount instruction to a `user` turn after the `tool_result` block or, on supported models, to a mid-conversation system message.